**Choosing between fast and perceptive moderation is avoidable**

Reading a post for what it means and deciding on it promptly are two separate requirements. People satisfy the first very well, though their review takes time. Simple pattern matching and bag-of-words models tend to fall short on meaning, often struggling with tone, intent and context. An application that needs semantic understanding together with quick decisions is a good match for Claude.